**One pass is enough for the configurations not chosen**

A sweep of model, effort and thinking settings for a Claude API workload produces many configurations that are neither a chosen result nor the current setup. These need not be run three full times on the eval, as the results and the baseline are. A single pass is acceptable for them so long as the report flags their figures. In a measured latency search, the flag for such one-pass numbers is "indicative".